Kenji's app writes plain-language overviews of equipment manuals for factory technicians. To accept the biggest files possible, he set his input cutoff to exactly the largest number of tokens his model can take, reasoning that anything at or under that number must fit.

The flaw is in what that number measures. A Claude model's context window is the most tokens it can take in one request, and that total includes Claude's answer. A manual that fills the whole window leaves no space for the overview. For Claude Opus 5.5, whose context window is 1 million tokens, Kenji's limit therefore needs to sit below 1 million with room set aside for the response. He then checks each request against that lower limit with token counting in the Claude API, `client.messages.count_tokens()` in Python, which returns input tokens before anything is sent.